**Test Auto mode checks on one device** is the procedure that confirms the provider reviews actions in Claude Desktop on 3P with Google Cloud's Agent Platform. Before Claude Code's built-in safety check ends on February 16, 2027, administrators run it for each model that users can select, starting at the step **Start a Code session in Auto mode**. It passes when the diagnostic report shows a `verdict` line and no `no_verdict` line. Instructions about **Server-side Auto mode checks** should be skipped, since that setting has no effect with this provider. Where the results table mentions a gateway, check the proxy set with a base URL key, if one is used.